To make logs readable, a developer on a newsroom fact-checking tool changed her Flask route: it now calls `.get_json()`, logs the dictionary, turns it back into a string and verifies that string. Since the change, each Claude Managed Agents notification is refused as invalid, though the JSON looks the same.

The signature on a Managed Agents webhook is a MAC (message authentication code) over the bytes that Anthropic sent. Parsing and re-serializing JSON changes those bytes and breaks the MAC. Flask `.get_json()` and Express `.json()` both lead to this failure.

The fix in Python is to give the raw body to the SDK:

```python
event = client.beta.webhooks.unwrap(
    request.get_data(as_text=True),
    headers=dict(request.headers),
)
```

Parsing beforehand is unnecessary, since `client.beta.webhooks.unwrap()` returns the parsed event. Her log line can use `event.id` and `event.data.type` after verification.